**List Slack Channels (Claude Tag API, beta)**

```
GET /v1/organizations/claude_tag/slack_channels
```

List Slack Channels returns the channels of one Slack workspace that have been set up for Claude Tag, ordered newest first by `created_at`. Channels that have not been set up are left out of the response, because Slack itself keeps the complete list of a workspace's channels. If the organization owns a workspace only through a Slack Enterprise Grid, the endpoint answers 404 for that workspace until it is set up.